An engineer at a publishing house has blocked out an afternoon to get single sign-on working for a manuscript-search MCP server whose identity provider is private. She wants to line up people and materials first.

Setting up OAuth sign-in through an MCP tunnel in Claude Enterprise has three prerequisites:

* **A running tunnel**, set up with Helm or with Docker Compose. She must be able to edit its configuration, and it must already have a route to the MCP server.
* **An Owner or Primary Owner**, who adds the MCP server's connector.
* **The authorization server's metadata**. The authorization server is the identity provider, and its metadata is usually at `/.well-known/oauth-authorization-server` or `/.well-known/openid-configuration`.

If she holds neither Owner role herself, she needs to book time with a colleague who does, because adding the connector is that person's step.